# Design note: a tool that keeps Claude API federation rules in sync

This note describes an internal tool that compares desired settings with live federation rules, the workload identity federation objects that mint OAuth tokens for external OIDC identities. It applies differences through the beta endpoint `POST /v1/organizations/federation_rules/{federation_rule_id}`, authenticating with an `org:admin` OAuth token.

**Scope of automation.** An OAuth token can manage rules whose `oauth_scope` is `workspace:developer` or `workspace:inference`, and it can set the field to either value. The field holds the space-separated scopes granted on minted tokens, and a new value replaces the old. Other scopes, `org:admin` among them, may need a Console session, so the tool reports those rules to a person and does not edit them.

**Archived rules.** An update to an archived rule returns 400. The tool treats such an entry as a request to create a new rule.

**Ordering.** Service accounts and workspaces that a request references must already exist in the organization, and a bad reference is rejected with 400. The tool therefore updates rules only after those resources are in place.

**Organization-wide enablement.** Setting `applies_to_all_workspaces` to true reaches every workspace, including ones that do not exist yet, so the tool flags that change for review. Switching it to `false` fails with 400 if the rule would be left with no enabled workspace. The tool does not assume that `false` disables a rule, because a rule with only a legacy `workspace_id` binding keeps minting.

**Error reporting.** Logs include the HTTP status and `error.details.error_code`. Alongside the general HTTP errors, this endpoint can answer 403 with the code `sandbox_egress_restricted`, and the tool records that value verbatim.